# Troubleshooting local session fields in the Claude Compliance API

These entries cover sessions returned by `GET /v1/compliance/apps/sessions/local`.

**`updated_at` in the list is earlier than on retrieval.** The list reports a lower bound for the last retained inference call. It can lag for a moment when a session is still active at a page boundary or at the upper end of a `created_at` window. Retrieve the session or its messages for the exact value, unless the session is truncated.

**The messages stop before the session ended.** Check `truncated`. It is true when a session has more than 100,000 inference calls, the most that the service can return for one session. The messages endpoint then supplies only the earliest calls, up to that count. For such a session, `updated_at` is a lower bound and can differ between the list and retrieve endpoints.

**`user.email_address` is null.** Either the account has been deleted, or the user no longer belongs to an organization that the key may read. On the messages endpoint the field is null in every case, because that endpoint does not resolve email addresses. Use `user.id` (prefixed `user_`), which identifies the authenticated user at the time of the session and is always set.

**A tag change is not visible.** The `tags` map shows the key and value text sent with the session's latest retained inference call, so an edit appears after the session's next call.

**`tags` is empty.** The latest retained call carried no tags, as happens with a call made in a project, or the organization's tags aren't served.